`anthropic.SessionToolRunnerOptions` is the third argument of `client.Beta.Sessions.Events.NewToolRunner`, the Go SDK call that constructs the session tool runner for Claude Managed Agents. The first two arguments are a context and the session ID. The returned runner executes allowed custom tool calls and is closed with `defer runner.Close()`. In the code, `runTests` is a tool built with `toolrunner.NewBetaToolFromJSONSchema`.

```go
runner := client.Beta.Sessions.Events.NewToolRunner(ctx, session.ID, anthropic.SessionToolRunnerOptions{
    Tools: []anthropic.BetaTool{runTests},
})
defer runner.Close()
```